**One command, annotated: the Docker Compose backup test for self-hosted Claude Managed Agents**

A backup test loads the dump into a second database, treats an error-free load as a pass, and then removes that database. The deployment stays up throughout. On Docker Compose, you leave the stack running, go to its Compose directory, and run:

```bash
docker compose exec -T postgres sh -c 'psql -U "$POSTGRES_USER" -d postgres \
    -c "DROP DATABASE IF EXISTS ${POSTGRES_DB}_restored" -c "CREATE DATABASE ${POSTGRES_DB}_restored"' \
  && age -d -i cma-backup.agekey cma_server-<old-version>.dump.age \
  | docker compose exec -T postgres sh -c 'pg_restore -U "$POSTGRES_USER" -d "${POSTGRES_DB}_restored" --no-owner --exit-on-error'
```

- **`psql` part.** It drops any leftover `_restored` database and creates a fresh one. After an error, you fix the cause and run the whole command again.
- **`age` part.** It decrypts the backup (use `age` 1.4.0 or later). Replace `cma-backup.agekey` and `cma_server-<old-version>.dump.age` with the paths of your backup key and backup.
- **`pg_restore` part.** It loads the decrypted dump into `${POSTGRES_DB}_restored`.
- **Variables.** Don't substitute `$POSTGRES_USER` or `$POSTGRES_DB`. The container sets them.

Success looks like `DROP DATABASE` and `CREATE DATABASE` with no error printed after them.

Nothing in the command starts a server on the second database, and you shouldn't add one. A server there would rerun the turns that were unfinished in the backup, calling your inference provider and MCP servers. If you use the Files API, your stored files could also be deleted.

Remove the test database when you're done:

```bash
docker compose exec -T postgres sh -c 'psql -U "$POSTGRES_USER" -d postgres -c "DROP DATABASE ${POSTGRES_DB}_restored"'
```